**It's the day of a planned key rotation and `axt-verify` rejects the checkpoint signature. Upgrade or escalate?**

Look up the 8-hex-digit key hashes that `axt-verify` printed in the published key fingerprints for the Access Transparency transparency log (in beta). Identify the ECDSA key listed as signing on the run date; on a switch date, that is the old or new key, whichever the checkpoint names. If the checkpoint has that key's hash and `axt-verify` trusts a different ECDSA key, install the release carrying the signing key.

Every other case, including an unlisted hash, is a security finding. Checkpoints signed from February 5, 2027 also show the ML-DSA-65 key's hash, which never explains the failure unless your release has that key built in.